**First time updating a skill through the Claude API. Do I send JSON with the file contents inside it? And does folder layout matter?**

The Create Skill Version endpoint, `POST /v1/skills/{skill_id}/versions`, takes form data. Set the content type to `multipart/form-data` and attach the files under the parameter `files[]`, which is an array of files. With curl, an attachment looks like this:

```bash
-H 'Content-Type: multipart/form-data' \
-F 'files[]=@/path/to/file'
```

Layout does matter, in two ways. Every file in the upload must be in the same top-level directory, so files split across two separate top-level folders don't qualify. That directory must also contain a SKILL.md file directly at its root. A SKILL.md that exists only in a nested subfolder doesn't meet the requirement.